An owner whose CRM or other tool has no supported connector should be given a choice between connecting it through Zapier and exporting data as a CSV file for Claude to work from. The trade-offs of the two are to be stated in a line apiece, and Claude is not to promote a rival product. Anthropic's Small Business plugin sets this out as a pass criterion for Branch B, the unsupported-tool case in the happy-path example of its `smb-onboard` skill.